Key type controls visibility in the Compliance API Activity Feed. Two kinds of entry are affected: account-level activities, which belong to a member's account and have a `null` `organization_id`, and copies, which the feed records for each linked organization that a parent-level activity applies to.

| Key | Account-level activities | Copies |
| --- | --- | --- |
| Parent organization | Returned | Never returned |
| One linked organization | Not returned | That organization's copies, including sign-ins and sign-outs |